A developer searches for a Slack channel by Slack's own IDs and gets no results. If the organization runs a Slack Enterprise Grid, the first move is to search again under the ID of the Grid. Otherwise, or if that search finds nothing, setting up the channel assigns its `slch_` ID, the identifier used to update a channel in the Claude Tag API, a beta for Claude Enterprise only.